# Code review: dashboard filters for Claude Code telemetry

A teammate proposed these panels for Claude Code's OpenTelemetry data, written as backend-neutral pseudocode:

```text
1. subagent tokens: sum total_tokens, claude_code.subagent_completed
2. summary reuse:   count precompute_reuse = "hit" / count all claude_code.compaction
3. survey override: claude_code.feedback_survey where enabled_via_override = "true"
4. plugin metrics:  claude_code.hook_plugin_metrics, metric values stored as strings
```

**Panel 1.** Replace the event with metrics. Subagent token and cost rollups belong to the token counter and cost counter, filtered to `query_source` `"subagent"`. Add a label noting that this category includes requests from agent-based hooks, which emit no subagent event.

**Panel 2.** The denominator is too broad. `precompute_reuse` records whether a compaction reused the summary that auto-compaction may prepare in the background before the context window fills. Claude Code sets it only for `trigger` `"manual"`, or for `trigger` `"auto"` on an idle compaction in an interactive terminal session. Divide by events that have the attribute. Besides `"hit"`, which means reuse, chart `"miss_custom_instructions"`, `"miss_hook"` and `"miss_not_ready"`, since each gives a reason that a fresh summary was computed.

**Panel 3.** Drop the quotation marks. `enabled_via_override` is a Boolean, `true` when `CLAUDE_CODE_ENABLE_FEEDBACK_SURVEY_FOR_OTEL` is set, and it appears on `session` survey events. The intent is right: this filter is how to check that the override reached the fleet.

**Panel 4.** Plugin-emitted values are Booleans or numbers, so type the columns accordingly. Plan for up to 20 keys per event, each named to match `^[a-z][a-z0-9_]{0,39}$`. Group by `plugin_id`, which has the form `<name>@<marketplace>`, and by `hook_event`, the hook event type that emitted the metrics.